# How an Idira SWA identity becomes a Claude API access token

SPIFFE is a standard for workload identity, and Secure Workload Access (SWA) is its implementation inside Secrets Manager from Idira, the company formerly called CyberArk. SWA does two things for a workload. It assigns a SPIFFE ID, and it issues a JWT-SVID (SPIFFE Verifiable Identity Document), which is a short-lived JSON Web Token carrying that ID.

To call the Claude API, the workload trades the JWT-SVID for an Anthropic access token through Workload Identity Federation (WIF). The pattern works wherever the SWA Agent runs: in Kubernetes pods, on virtual machines and on bare-metal hosts.

Some groundwork has to exist before the exchange can succeed. On the Idira side you need an SWA trust domain containing a node group that gives your workload its SPIFFE ID, and the SWA Agent has to be running on the workload's host. On the Anthropic side you need permission in the Claude Console to create service accounts, federation issuers and federation rules. Token lifetime is the remaining condition: set the trust domain's `jwt.token_ttl` to `3600` seconds or lower, since Anthropic by default turns away JWT-SVIDs that live longer.

There are two ways to get the JWT-SVID to the Claude SDK. In the file-based setup, a tool named spiffe-helper obtains the token from the SWA Agent, saves it to a file and swaps in a fresh one ahead of expiry, and the SDK reads that file. If you would rather fetch the JWT-SVID in your own code, use a token provider.